**Q: Okay, so if I kick off log-leave in the Employment Counsel plugin, what should I have handy? And is it going to be one of those long back-and-forths?**

It shouldn't be. The log-leave skill in Anthropic's claude-for-legal repository tells Claude to ask everything in a single prompt instead of one question at a time. Have these ready:

- Employee name or role (anonymized is fine)
- The state where they work, which determines which rules apply
- Leave type
- Leave start date
- Whether the leave is intermittent
- Expected return date, if known (leave it blank otherwise)
- Whether the designation notice has been sent, and if so, when
- Whether medical certification has been requested, and if so, when

Claude uses the answers to compute the first upcoming deadline.